Developers looking for a 45-minute, hands-on introduction to giving a Managed Agent memory can find one in Anthropic's anthropics/cwc-workshops GitHub repository, under `agents-that-remember`. The code there is offered only as a sample: nobody maintains it, and contributions are not accepted. It was written for Code with Claude 2026, where it is listed as Workshop W3 and titled "Agents that remember — Memory stores and Dreaming".